How many sessions did each charge point handle, and how many kWh did it deliver, for a given team over a given period? The Monta charger report holds those per-charge-point figures. In the Monta plugin for Claude, the command that fetches this report and produces a summary of it is `/charger-report`.